`async_tools` is an entry in each model's `capabilities` object in the Claude Models API, and it reports whether the model supports async tools. Async tools let an application answer a slow tool call right away and send the result later. If `async_tools.supported` is `false`, the API returns a 400 error for a request that has either the `wait_20261101` tool or a `tool_result` block with `status: "running"`.